**Q: My manager wants more than a yes or no on whether AI engines mention us. I've heard OpenLens can benchmark us against rivals and show trends as well. Is that true?**

Yes, according to the OpenLens listing in the Claude plugin marketplace. The listing describes three kinds of analysis alongside the basic visibility check. Users can compare their brand against competitors. They can see which sources the AI engines cite, with engines meaning platforms such as ChatGPT, Perplexity and Gemini. They can also track how the brand's presence shifts over time. Among the OpenLens tools available to Claude are `add_competitors` and `get_citations`, whose names correspond to the first two of those capabilities.